Before a cheese importer closes its trade-fair workspace, the buyer who owns it asks the developer to leave one conversation alone: the supplier follow-ups that she opened from a Cowork session. The developer intends to treat that conversation as the lasting record.

That is unsafe for a project in the new projects experience on Claude Enterprise. When the Compliance API's Delete project removes a Cowork session from which the project's owner opened a chat, the chat can stop taking messages, and it should not be relied on to remain after the call. It may live in another project or none, and the delete response will not mention it.

The developer should save it first: call List chats with the owner's ID in `user_ids[]` and no `project_ids[]`, then fetch the content with Get chat messages. Both need `read:compliance_user_data` on a Compliance Access Key.